Higher risks in a trial can be defended by greater potential benefit or by serious disease, according to the instructions in Anthropic's clinical-trial-protocol skill (anthropics/healthcare). Claude is directed to make that case where it applies, to set identified risks against potential benefits, to compare them with what standard care or no treatment would risk, and to state an ethical justification. These four elements make up the Risk-Benefit Balance in subsection C of Section 2.3, Assessment of Potential Risks and Benefits.